The same invitation script succeeds on one laptop and fails on another at a garden-design studio. Both developers hold an access token with the `org:admin` scope, yet the second one keeps receiving a 403 with `api_key_sensitive_actions_disabled` from `POST /v1/organizations/invites`.

The difference is in the environment. The second laptop also has `ANTHROPIC_API_KEY` set, left over from prototyping the studio's planting assistant. When a key and an access token are both set, the SDK and the `ant` CLI send the key. Inviting someone is a sensitive action in the Admin API, which API keys cannot perform by default, so the request is refused even though a valid token is present.

Clearing the variable fixes it:

```bash
unset ANTHROPIC_API_KEY
```

On the next run, the invitation goes out with the access token.